**Decision guide: changing an existing organization webhook endpoint in the Claude API**

The Claude API's beta organization Webhooks API has three operations that alter an organization webhook endpoint after it exists. Each one identifies the endpoint by the `{webhook_endpoint_id}` in its path.

**Do some of the endpoint's fields need new values?** Use the update operation, `POST /v1/organizations/webhooks/{webhook_endpoint_id}`. There is no need to resend everything, because the API changes only the fields that you send. Note that the method for updating is `POST`.

**Does the endpoint need a different signing secret?** That has its own operation, `POST /v1/organizations/webhooks/{webhook_endpoint_id}/regenerate_signing_secret`. Two consequences come with it. The previous secret ceases to work right away, and the response to this call is the only place where the replacement secret is returned.

**Should the endpoint be removed?** Call `DELETE /v1/organizations/webhooks/{webhook_endpoint_id}`, which deletes the organization webhook endpoint with that ID.

**Is the question whether the endpoint is sent deliveries?** The API describes that with a type called `BetaOrganizationWebhookEndpointState`. Its meaning is whether deliveries are sent to an organization webhook endpoint, and it takes one of two string values: `"enabled"` or `"disabled"`.

The three requests side by side:

```
POST /v1/organizations/webhooks/{webhook_endpoint_id}
POST /v1/organizations/webhooks/{webhook_endpoint_id}/regenerate_signing_secret
DELETE /v1/organizations/webhooks/{webhook_endpoint_id}
```